`memory_sync_interval` influences, but does not fix, how quickly two running self-hosted Claude Managed Agents sessions (beta) see each other's changes to a shared memory store. A change arrives only after both sessions have synced, so the delay has no set length. Shortening this `EnvironmentWorker` option (TypeScript `memorySyncIntervalMs`, Go `MemorySyncInterval`) shrinks the window during which the other session works from stale memories. The price is a larger number of memory store requests.